A Legacy ZDR arrangement is what provides zero data retention (ZDR) to a Claude Platform vendor whose customers ("end customers") apply to Anthropic directly for ZDR on Covered Models. The Platform Zero Data Retention terms extend that arrangement to the Covered Models that the terms cover. A third element, Anthropic's approval, sets which end customers can use ZDR on those models.